**Q: After confirming an OOM kill, where does the claude-cookbooks sample runbook say to look up how much memory the container is allowed?**

Look in the service's Kubernetes deployment manifest. Step 2 of `managed_agents/example_data/sre/runbooks/oom.md`, the sample out-of-memory (OOM) runbook that Anthropic provides as example data for the Claude Managed Agents cookbooks, says to open this file, with `<service>` replaced by the service's name:

```
infra/k8s/<service>-deploy.yaml
```

Inside the manifest, check the container memory limit at this field:

```
spec.template.spec.containers[].resources.limits.memory
```

The runbook's next step compares that value with the service's documented working set, the memory the service is documented to need, to decide whether the limit should be raised.